**Pointing the demo agent at a different app**

To have the autonomous coding agent build an app other than the default, a developer first writes the complete specification as `BUILD_PLAN.md` inside a new `prompts/{project-name}/` folder. Three extra files may sit beside it: `EXAMPLE_TEST.txt`, `DEBUGGING_GUIDE.md` and `system_prompt.txt`. The Docker image must then be rebuilt and pushed before the session is started with `make launch PROJECT_NAME={project-name}`. This four-step procedure comes from CLAUDE.md in `anthropics/riv2025-long-horizon-coding-agent-demo`, a repository made for the AWS re:Invent 2025 demo that is archived and unmaintained.